A general manager reads the morning reply over coffee and has no wish to scroll through a block of code to learn whether yesterday's data was complete.

The morning-plant-pulse skill in Anthropic's Claude for Manufacturing plugin sets how the day's record from `day_records.json` is shown. In the reply, Claude is told to give it one line containing the record's key, `data_complete`, the gap, and whether it was stored or not. On the Operations page, and in a reply that prints the page in full, the record appears as the field and value table that `shared/replies.md` asks for, with plain values, for example:

```
data_complete | false
```

The skill rules out showing the record as a YAML or JSON block. The key the manager sees has the form `<site>_<YYYY-MM-DD>`.